**I review workflows for our regulatory writing team. What does the clinical-trial-protocol skill check before it finalizes the assembled protocol?**

Step 5 of the skill, the concatenation step in the anthropics/healthcare repository, carries a quality checklist to verify before finalizing. All three section files from Steps 2, 3 and 4 must exist and be readable, and `protocol_complete.md` must have been created successfully. All 12 section headers have to be present, with no content truncation or missing sections. The metadata must be updated correctly, and the final summary must display all information. The list also includes two size checks: a reasonable file size, with 500KB-2MB typical, and an appropriate line count of about 5,000-15,000 lines.